While reviewing a pull request, a senior engineer at an events company notices that a new Zoom diagnostic page refuses to start unless the app's client ID and secret are set. A teammate copied that startup check from another Zoom integration. Should it stay?

It should be removed if the page runs only core diagnostics with Zoom's Probe SDK. The probe-sdk skill reference in the partner-built Zoom plugin for Claude (GitHub repository anthropics/knowledge-work-plugins) says not to require `ZOOM_CLIENT_ID`, `ZOOM_CLIENT_SECRET`, or account-level OAuth tokens for core Probe diagnostics. OAuth tokens are credentials that authorize an app's access. The same reference explains that the Probe SDK needs no Zoom Marketplace credentials for core diagnostics, so the check demands values that those diagnostics don't need. The reviewer asks the teammate to drop both variables, and any account-level token, from the page's startup requirements.